The Financial Prompt Library is a tool within Anthropic's Financial Analysis Solution (FAS), a foundation for building financial services AI agents. It contains prompts for DCF (discounted cash flow) modeling, comparable analysis, earnings interpretation and risk assessment. Anthropic describes the prompts as "battle-tested" and says they encode best practices from leading financial institutions.